**5 minutes or 24 hours: how long stale OAuth metadata lasts on an MCP tunnel**

Two time limits govern how soon a metadata correction takes hold for an MCP tunnel connector in Claude Enterprise. A copy older than 5 minutes is replaced at sign-in, provided that Claude can read both the MCP server's and the authorization server's metadata. One failed read is enough for Claude to be able to keep the old copy for as long as 24 hours, which holds up fixes to both documents, including a changed `resource`. These limits apply with split metadata or a Tunnel OAuth configuration, where the two documents are saved together.